`stop_reason.type` and `stop_details.type` combine with a logical OR in a Claude Managed Agents refusal check. The turn was refused when at least one of them equals `refusal`, and agreement between them isn't required because either can be the only sign. This Python function takes the two values as parsed JSON and allows for `stop_details` being `null`:

```python
def turn_refused(stop_reason, stop_details):
    by_reason = stop_reason["type"] == "refusal"
    by_details = stop_details is not None and stop_details["type"] == "refusal"
    return by_reason or by_details
```